Suppose your program launches a local stdio server through a Model Context Protocol (MCP) SDK and calls Claude through the Anthropic SDK. The objects on the MCP side have MCP types, while requests to Claude need Claude API types. Hand-written glue between the two is unnecessary, because the Anthropic SDK provides functions for the conversion. These are the client-side MCP helpers, meant for developers who manage their own MCP client connection, including connections used for prompts and resources.